**Key mistakes and the status codes they produce for Claude Academy**

Pasting only part of a key into a request for Claude Academy enrollments, at the Admin API's `GET /v1/organizations/academy/enrollments`, produces a 401. So does using a disabled or deleted key, or any key other than an Enterprise Admin API key. Leaving off the `read:academy` scope leads to a 403 with the message `Missing required scopes. Got: {scopes} Needed: {scopes}`. A key from an organization that isn't a Claude Enterprise organization gets a 400 reading `this endpoint is not supported for this organization type`.